A business analyst keeps writing needs like "users need login," and testers complain that nothing covers failures or first-time screens.

The write-spec skill in Anthropic's product-management plugin uses the standard user story format: "As a [user type], I want [capability] so that [benefit]". Stories are grouped by persona and ordered by priority, most important first. The user type should be specific ("enterprise admin", not just "user"), the capability says what the person wants to accomplish rather than how, and the benefit explains the value delivered. Stories should include edge cases (error states, empty states, boundary conditions) and different user types when the feature serves several personas.

One of the skill's examples reads: "As a team admin, I want to configure SSO for my organization so that my team members can log in with their corporate credentials".